**Helm chart 3.0.0 as the support minimum for MCP tunnels**

Helm chart 3.0.0 is the oldest chart version that Anthropic supports for MCP tunnels in Claude Enterprise. Support covers 3.0.0 and every later chart version, and it extends to the images that belong to those releases. The minimum can be raised over time, and Anthropic gives notice before it raises it.